The `weather` project for the Go Model Context Protocol (MCP) weather server is set up with five commands. On macOS or Linux, they create the directory, enter it, initialize the Go module, install the MCP Go SDK and create the server file:

```bash
mkdir weather
cd weather
go mod init weather
go get github.com/modelcontextprotocol/go-sdk/mcp
touch main.go
```

Windows PowerShell changes only the first and last of these, using `md weather` for the directory and `new-item main.go` for the file.